At a logistics company that runs many Slack workspaces under one Enterprise Grid organization, tickets arrive from the warehouse, finance and sales teams within the same hour. Each says Claude ignores them, in channels and in direct messages alike. The helpdesk analyst checks with the people who manage Claude and learns that nothing was changed there.

Silence from Claude Tag across an entire Grid has a known explanation. On Slack Enterprise Grid, the Claude app's organization-level authorization can be revoked on Slack's side while everything in Claude stays as it was. Once that happens, the mentions never reach Claude at all, which is why there is neither a reaction nor a reply, and why every workspace in the Grid goes quiet. The analyst should escalate to a Slack org owner or org admin, who reinstalls the app over the existing one without uninstalling it first.